# The color system that Claude gives an MCP App

When an MCP App, an interactive interface inside a Claude conversation, runs in its host client, it receives a set of style variables automatically. These are CSS custom properties, and an app that references them looks native to Claude. The color variables are called color tokens.

Token names combine a family with a variant. Three families style backgrounds, text, and borders: `color-background-*`, `color-text-*`, and `color-border-*`. All three share the same ten variants, which are `primary`, `secondary`, `tertiary`, `inverse`, `ghost`, `info`, `danger`, `success`, `warning`, and `disabled`. Combining the parts gives names such as `color-background-primary` and `color-text-danger`. Semantic accent colors signal status.

A fourth family, the ring tokens, is shorter. It consists of `color-ring-primary`, `color-ring-secondary`, `color-ring-inverse`, `color-ring-info`, `color-ring-danger`, `color-ring-success`, and `color-ring-warning`. Tertiary, ghost, and disabled rings are not part of the set.

Every color token adapts to light and dark mode on its own. Four common tokens show how:

| Token | Light mode | Dark mode |
| :- | :- | :- |
| `color-background-primary` | `#FFFFFF` | `#30302E` |
| `color-background-secondary` | `#F5F4ED` | `#262624` |
| `color-background-inverse` | `#141413` | `#FAF9F5` |
| `color-text-primary` | `#141413` | `#FAF9F5` |

The inverse background and the primary text color hold identical values in both modes, so inverse surfaces pair with `color-text-inverse` instead.

In CSS, a token is read with `var()` and a leading `--`:

```css
.error-message {
  background: var(--color-background-danger);
  color: var(--color-text-danger);
  border-color: var(--color-border-danger);
}
```

Structural elements should use these host tokens, while brand colors may serve for accents and identity.